**Pre-flight checklist: is this cluster ready for the egress gateway?**

Work through this list before installing `cma-egress`, the proxy between sandboxes and the internet, on a Kubernetes deployment of self-hosted Claude Managed Agents.

**Workstation**
- [ ] The deployment already exists, and you have its `REGISTRY`, `TAG`, and `PLATFORM` variables.
- [ ] Both of its values files, `cma-server-values.yaml` and `cma-values.yaml`, are at hand.
- [ ] Your shell is in the top directory of the installed release's archive.
- [ ] OpenSSL is version 3.0 or later.

**Deployment tooling**
- [ ] Automated sync is off in Argo CD or any similar tool. Left on, it can revert your edits and restart what you stopped. It stays off until everything runs again and the tool's source matches what you deployed.

**DNS and platform**
- [ ] Node-level DNS, if used, is off on sandbox nodes. A sandbox that can reach it fails its startup checks.
- [ ] Sandboxes are excluded from any policy of yours that allows cluster DNS.
- [ ] On Azure Kubernetes Service (AKS), the AKS requirements for `gateway` mode are met.

**Server ports**

The server chart's upgrade puts a new network policy over the servers' pods. It closes metrics port 9464 and admits every source on API port 8400. Since a connection passes when any one policy admits it, an existing limit of yours on 8400 stops working. Pick the column that fits:

| | No limit of your own on 8400 | Keeping your limit on 8400 |
|---|---|---|
| Setting in `cma-server-values.yaml` | none needed | `egressGateway.ownAPIPortPolicy: true` |
| Port 8400 | open to every source | your policies allow clients or load balancer, sandboxes and dispatcher in `cma`, and pods labeled `anthropic.com/role: environment` in `cma-server` |
| Prometheus on 9464 | set `server.telemetry.prometheus.scraper.namespace` to Prometheus's namespace | allow the scraper in your own policies |